**What are "learning components" in the check-for-understanding skill, and can Claude just take the first one listed?**

Learning components are the granular learning targets that together make up a standard. The k12-check-for-understanding skill (anthropics/k12-teacher-skills) gets them from the Learning Commons Knowledge Graph with this call, where `caseIdentifierUUID` is the identifier stored when the standard was resolved:

```
find_learning_components_from_standard(caseIdentifierUUID)
```

The skill treats the returned components as candidate scope anchors, meaning the options for what the 1–3 item check will focus on. Taking the first is not allowed: Claude is told to review all of them, because the first one returned is not the most assessable.